Division by zero in a peer-comparison workbook can be handled with `=IFERROR(C7/D7, 0)`, which puts 0 in the cell when the division fails. For a conditional calculation, `=IF(B7>0, C7/B7, "N/A")` divides only if B7 is greater than zero and displays "N/A" in other cases. A margin or other simple ratio needs only `=B7/C7`. These patterns appear among the financial calculations in the formula reference of Anthropic's comps-analysis skill, in the market-researcher plugin of the financial-services repository.